**Q: I've been away for a while. Are Claude Opus 4, Opus 4.1 and Sonnet 4 still fine to use on the Claude API?**

All three have been retired and are no longer available:

| Model | Full ID | Retired |
|---|---|---|
| Claude Opus 4.1 | `claude-opus-4-1-20250805` | Aug 5, 2026 |
| Claude Sonnet 4 | `claude-sonnet-4-20250514` | Jun 15, 2026 |
| Claude Opus 4 | `claude-opus-4-20250514` | Jun 15, 2026 |

For either Opus model, the suggested replacement is Claude Opus 5.6, `claude-opus-5-6`. The dates above apply to the Claude API, Claude Platform on AWS, Claude Models on Google Cloud (Anthropic managed) and Microsoft Foundry. Amazon Bedrock and Claude Models on Google Cloud (Google managed) decide their schedules separately.